**Q: We have Shift-JIS files that must stay Shift-JIS. Claude Code's Edit tool rejects them with `File is not valid UTF-8`. Can Claude still change them?**

Yes, through the shell. Let Claude make the change with a command that reads and writes the file in its own encoding and leaves the other bytes intact. The error message itself tells Claude to do this for text files, and it names these options:

- `iconv`
- PowerShell's `Get-Content` and `Set-Content` with `-Encoding`
- For damaged UTF-8, a command that works on bytes, such as `LC_ALL=C sed`

The Edit, Write, and NotebookEdit tools aren't suited to the job, because they write UTF-8 (or UTF-16LE behind its byte-order mark) and never convert an encoding themselves.